**Timeline: one manifest entry through Step 3 of the Claude Code Migration Kit**

This sequence follows a single source file through translation as the kit's kickoff prompt, `prompts/04-translation-kickoff.md`, directs it.

1. **The entry joins the queue.** The file is listed in `migration/manifest.tsv` and has no translated counterpart on disk. That absence alone puts it in the queue.
2. **A batch picks it up.** Claude runs a workflow that moves down the queue in batches, with 100 as the placeholder size.
3. **The implementer reads the rulebook.** So does every other agent. The kickoff is deliberately brief, because the kit holds that "By Step 3 the rulebook is the prompt", and that needing a longer kickoff shows the rulebook is unfinished.
4. **The file is translated.** One implementer handles this one file. Anything that the rulebook doesn't decide receives a greppable marker such as `TODO(port)`, and a status trailer goes at the bottom.
5. **Reviewers and fix agents take their turn.** The compiler stays off throughout, since its job is to grade everything in the next step. One exception applies: where Step 4 has dissolved into the translation loop, the rulebook's §0 names a cheap referee to run inside the loop.
6. **The entry leaves the queue.** With its translated file on disk, the entry no longer meets the queue's definition. A later rerun passes over it and continues with whatever is still untranslated, which is what the kit means when it says that reruns resume for free.